Daniel Jacobson, Director of Product Management for Developer Products at HubSpot, does most of his first-draft work in Claude Cowork on strategy memos and decision docs. His input is usually a short brief plus pointers, such as a Slack thread or a meeting transcript. He also wrote a memo-writer skill that captures his voice and decision frameworks, which means he doesn't have to re-prompt those each time he starts a document.